**Looking over a change and checking it for vulnerabilities in Claude Code**

Before shipping, two questions come up: what exactly changed, and does the change contain security vulnerabilities? Claude Code answers the first with `/diff`, which displays the changes. For the second, it inspects the diff for vulnerabilities when you run `/security-review`. Each command goes at the start of its message inside the session.